Anthropic's migration guide for Claude Opus 5.6 is the reference for moving off Claude Opus 4.5 (`claude-opus-4-5-20251101`), which was deprecated on November 23, 2026 with a Claude API retirement date of January 22, 2027. It sets out what to change. Developers heading to Claude Opus 5.5 (`claude-opus-5-5`) can use it too, with a caveat: most of the changes apply to that model, but not every one. The differences between the two models are described in "What's new in Claude Opus 5.6".